Marisa leads the compliance team at a logistics company whose staff use Claude every day. Her team has a written policy on what may be sent to the assistant, but so far it has relied on reminders in a staff newsletter. She wants the policy applied before content gets to Claude.

Inference hooks, a feature generally available on Claude Enterprise plans, fits this goal. It lets a compliance team inspect and enforce policy on every prompt, tool call response, and uploaded file text before it reaches Claude. An Owner or Primary Owner turns it on, and Claude then sends every prompt to a server the company hosts, which answers allow or deny. Marisa should also review the "Failure handling" setting, because by default a request goes ahead unchecked if that server fails to answer.